"Unclear" has a precise meaning in step 4 of Anthropic's single-agent-loop-kit skill, the step in which the main agent begins calling a subagent as a tool instead of handing off to it. The label applies when the new variant is worse by a single rep (one run of an eval task), the task in question never calls the tool, and the trace shows no cause. The recommendation is then more reps, as "When a result is unclear" in the kit's `SKILL.md` describes.